A consultant supports two labs. The first has datasets whose technologies differ moderately, and the second has datasets from very different systems. She wants an approach for each.

The sysVI (System Variational Inference) reference in the scvi-tools skill of Anthropic's bio-research plugin gives two alternatives according to the strength of the system effect, meaning technology, study or lab variation. For moderate effects, scVI takes system as a covariate:

```python
scvi.model.SCVI.setup_anndata(
    adata,
    layer="counts",
    batch_key="sample",
    categorical_covariate_keys=["system", "technology_version"]
)

model = scvi.model.SCVI(adata, n_latent=30)
model.train()
```

For very different systems, each dataset gets its own scVI model, and each latent space is stored separately:

```python
scvi.model.SCVI.setup_anndata(adata1, layer="counts", batch_key="sample")
model1 = scvi.model.SCVI(adata1)
model1.train()

adata1.obsm["X_scVI"] = model1.get_latent_representation()
```

The same lines are repeated for `adata2` with `model2`. An additional step then aligns the two latent spaces with CCA or Harmony.